For a monthly quality report on a bicycle-repair chatbot, a developer plans to sample conversations from the company's own cloud bucket, the one that collects Claude's safety records. She reasons that files stored in her account are files she can open.

The plan fails under Enterprise Frontier Safeguards (EFS), the beta Zero Data Retention offering on Claude Platform. What EFS writes to customer-owned storage is Sealed Safety Data. It contains prompts, responses, and model reasoning, and all of it is encrypted in Anthropic's format. Her team can't read it, even though the bucket belongs to the company.

Since Anthropic doesn't retain prompts and responses under EFS either, the report needs another input. If she wants readable conversations to sample, the chatbot has to record them itself as it sends requests and receives answers.